**Q: A colleague told me the S&P Global tear-sheet skill doesn't let Claude take numbers from earlier in the chat, even numbers it just retrieved. True?**

Your colleague has it right. The tear-sheet skill, part of the S&P Global plugin in anthropics/financial-services, saves retrieved data to intermediate files under `/tmp/tear-sheet/` and marks this as a critical rule: "The files — not your memory of earlier conversation — are the single source of truth for every number in the document." When Claude generates the Word (DOCX) file in Step 4, it is told to read values from those intermediate files and not to rely on conversation context for financial data.